**Briefing for product teams: questions and answers on a privacy-legal PIA**

*What will we be asked about harm?* The pia-generation skill, in the privacy-legal plugin of Anthropic's claude-for-legal repository, drafts a Privacy Impact Assessment (PIA) after an intake conversation. Four of its questions concern what could go wrong: the harm to a person if the data leaked, the chance that the data enables discrimination even by accident, whether the processing would surprise users, and whether an opt-out exists or should exist.

*Is the question about surprise a legal test?* No. The skill calls "Would users be surprised this is happening?" the "creepy test" and says it is not a legal standard, though it is a useful one.

*How are risks recorded?* Under the default template, each risk has a likelihood and an impact rated L/M/H, a specific mitigation, an owner, and a status of Done, Planned or Gap. An assessment of the residual risk after mitigations comes below the table.

*Which user rights does the template cover?* A separate table asks whether and how people can exercise access, deletion, correction, portability and objection.

*Can the privacy policy hold up a launch?* The skill says to check every PIA against the policy commitments in the plugin's config CLAUDE.md and to flag each mismatch, since the policy or the processing must change before launch. It describes three common cases. A feature may collect data that the policy does not list. It may share data with an ad partner although the policy says "we don't sell data," and that might be a CCPA sale. It may keep data post-deletion although the policy ties retention to an active account.